# Troubleshooting: Windows users of Claude Desktop on 3P get tasks without the virtual machine

**Symptom.** Some Windows users of Claude Desktop on third-party (3P), the Claude Desktop app in third-party inference mode, get only tasks without the virtual machine. In a task, Claude works with files and tools on the device, and the app runs a virtual machine for this work.

**Cause to check: a legacy `.exe` install.** This install has no virtual machine, so it limits what Claude can do in tasks. It can be present for two reasons:

- A user ran Claude Setup (`Claude Setup.exe`), the interactive single-device installer that claude.com/download serves for Windows. Without an administrator's approval, it can offer the legacy install.
- The legacy install was already there when you provisioned the `.msix` package. Provisioning does not remove it, and users who open it stay limited.

**Fix.** Remove the legacy install while working as each affected user. Do not use the system account or an elevated session.

1. Quit Claude Desktop.
2. Open a Command Prompt and run:

```bat
"%LOCALAPPDATA%\AnthropicClaude\Update.exe" --uninstall -s
```

3. When the command has finished, delete the `%LOCALAPPDATA%\AnthropicClaude` folder and the Start menu shortcut `%APPDATA%\Microsoft\Windows\Start Menu\Programs\Claude.lnk`.

**Prevention.** On Windows devices that you manage, deploy the `.msix` package or the offline installer, and ask users to leave Claude Setup alone. For a one-device pilot, installing from claude.com/download is the normal route, provided that the organization hasn't already deployed Claude Desktop to that device. The administrator prompt must be approved there, by the user or by an administrator, because Claude can't run shell commands in tasks without that approval.